**Q: I hold the Claude Tag Admin permission, so I assumed the guest-channel setting was fully mine. Last week I set a workspace to Restrict, and now I want to put it back to Inherit. Why can't I?**

The permission covers only half of that setting's choices. A Claude Tag admin, on the Enterprise plan, can set **How should Claude work in channels with guests** to **Restrict** or **Channel only** for a scope, such as a Slack workspace or a channel. Choosing **Full access**, or setting a scope back to **Inherit**, stays with Owners.

You were allowed to move the workspace to **Restrict**, and you could switch it to **Channel only**, but returning it to **Inherit** needs an Owner of your Claude organization.